A music producer's helper app captures the mixing console window, attaches the capture to a message, and then appends "mute the third drum channel." The clicks often land on a neighboring channel.

One thing to check is the order of the blocks. The app calls Claude Opus 5.5 on the Claude API with the computer use tool (`computer_toolset_20260801`), and each user turn has a `content` array that can hold both the written instruction and the screenshot. The instruction text belongs first and the screenshot image after it. Claude then has the description of the target before the image is processed, which improves click accuracy. For this app, the change is to swap the two blocks, so that "mute the third drum channel" precedes the picture of the console.